A fifteen-minute review cycle in place of days of back-and-forth is the change that Asana's Chief Product Officer, Arnab Bose, described for producing marketing briefs. The marketer supplies only a request with two things in it, the objective and the target audience. An agent then gathers the relevant context and writes a structured draft for the team to look over. That agent is the Campaign Brief Writer, an Asana AI Teammate.